During sales training sessions, an instructor named Kenji plays product videos from his screen with the sound on. The developer of the training app wants that soundtrack handled apart from the trainees' voices.

In the Zoom Video SDK for Windows, sound from shared content has a callback of its own, `onSharedAudioRawDataReceived(AudioRawData* data)`. It delivers audio from a screen share, separate from participant audio. The Zoom plugin's raw audio capture guide, in Anthropic's knowledge-work-plugins repository, overrides it in a class derived from `IZoomVideoSDKDelegate`, the SDK's callback interface:

```cpp
void onSharedAudioRawDataReceived(AudioRawData* data) override {
    // Audio from shared content
    // Separate from participant audio
}
```

The argument is an `AudioRawData` pointer, the same type that the participant callbacks receive, so `GetBuffer()` and `GetBufferLen()` give the PCM samples and their size in bytes. The trainees' voices arrive through `onMixedAudioRawDataReceived` or `onOneWayAudioRawDataReceived`.